A bioinformatician notices that her AI use consists of sitting at the keyboard and typing "next step" over and over; once she leaves for a seminar, nothing moves. AI Fluency for Scientists (beta) on Claude Academy describes this limit: in a chat the user directs every step, so the AI saves time only while the user is there. The part of the course called "Learn to work agentically" is the one she needs. It shows how to hand over a whole workflow and how to know whether the result can be trusted. She finishes it with two things: a tested skill that does part of her work the way she would, and an agent that reports on her field every week.